A site reliability lead named Marcus has a meeting booked with his company's admin to ask for access, and he wants to know what to prepare. His team has dashboards, logs and a code host, but no pager integration.

The first installation step of Anthropic's On-Call Kit (anthropics/oncall-kit) covers this. Before asking anyone for anything, Marcus verifies that a read-only connection exists for each capability he will bind: metrics (Grafana, Datadog or similar), logs, code host, pager and alert channels. A capability is the kit's word for a kind of tool, independent of vendor.

The absent pager connection doesn't stop him. The kit works around each gap, and the Gaps section of `STACK.md`, the generated file that maps capabilities to tools, records exactly what the team loses. What matters is that he learns what is missing before the admin conversation and not after it.